"You can't save time with AI you don't trust," said Stanislas Polu, co-founder and CTO of Dust, explaining why the company aimed for agents accurate and capable enough for enterprise teams to rely on for real work and not only for answering questions. That trust matters because Dust assumes its best agent builders are those nearest the task, such as a support manager, a RevOps lead or a chief of staff, who are often not engineers. Dust refers to these builders as AI operators.